**Getting one ranked review from a many-file pull request**

A pull request that touches many files can produce scattered, overlapping review comments. To receive a single ranked and deduplicated list instead, give Claude Code a request like this:

```text
use a workflow to review every file changed in this PR for correctness issues, then merge the per-file findings into one ranked summary
```

Claude responds with a dynamic workflow, a script coordinating subagents, in which each changed file gets its own reviewer and one final agent ranks and deduplicates everything they found. The pattern is called "review every changed file and write one summary."